**Q: What's in the AgentMail plugin? Just a list is fine.**

The AgentMail plugin in the Claude marketplace, which gives an agent its own email address, includes six components:

- `agent-email-patterns`, on architecture patterns for agents that communicate over email
- `agentid`, for creating third-party accounts with AgentID
- `agentmail`, for building with the TypeScript or Python SDK
- `agentmail-cli`, for operating AgentMail from a shell
- `agentmail-mcp`, for configuring or troubleshooting the hosted MCP server
- `agentmail-toolkit`, for adding AgentMail tools to agent frameworks

Note that `agentmail` is the name of one component within the plugin, alongside the other five.